**Design Note: Announcing Task Creation by Notification in MCP's SEP-1686**

*Context.* SEP-1686 (Tasks) is a Model Context Protocol (MCP) proposal created 2025-10-20 and preserved as a historical record of the experimental tasks feature in the `2025-11-25` specification. A task lets a client poll for the state and result of a request, so the server needs some way to say that polling can begin.

*Options.* The initial request could return synchronously with task metadata, changing response semantics as proposal #1391 had suggested, or the server could send a separate notification.

*Decision.* Servers send `notifications/tasks/created`, and doing so is required of every server that creates a task.

*Reasons.*

- **Dispatch does not block.** A server that passes work to a queue or other background system can acknowledge the request at once. It notifies the client later, when that system confirms task creation, and the initial request/response cycle is not held up in the meantime.
- **Clients can race two outcomes.** The client waits on the original response and on the notification together. Against a server with no task support, the response wins because no notification is ever sent. Against a supporting server, the notification typically comes first or approximately simultaneously, and polling begins. A synchronous design would force the client to wait for the response before learning whether to poll.
- **Progress keeps its meaning.** Progress tokens must be associated with an in-progress operation, which is implicitly bounded by a request/response pair. An early response carrying task metadata would have required progress to continue after it, stretching "operation" to cover tasks that outlive that pair. Progress notifications instead stay tied to the initial request's lifecycle, and future task-based progress can be linked through the `modelcontextprotocol.io/related-task` metadata key.

*Follow-up.* The authors recommended that a future SEP clarify the definition of "operation".